**"Every activity at least once" sounds great. So one request with a big `limit` gets me everything?**

That guarantee has a condition: it applies to a correctly paginated traversal of the Compliance API Activity Feed. A page holds at most 5,000 activities, and a response with `has_more` set to `true` means unread pages remain. Keep going until it turns `false`:

```text
cursor = stored_cursor
loop:
  page = GET /v1/compliance/activities?before_id={cursor}&limit=5000
  store(page.data)
  if page.first_id is not null:
    cursor = page.first_id
  if not page.has_more: break
persist(cursor)
```

Pass cursors back unchanged, since they are opaque strings you must not parse. A traversal done this way returns each activity at least once. Retries after a partial failure may repeat some, so deduplicate on `id`.